**Taking a finished project's workspace off a destination**

When a client engagement ended, Darnell, a consultant who administers his firm's organization, noticed that the project's workspace was still among those attached to a telemetry destination. He wanted that single entry gone from the destination.

The Claude API's Remove a Telemetry Destination Workspace endpoint does this. It removes one workspace from a telemetry destination's workspace list:

```
DELETE /v1/organizations/telemetry_destinations/{destination_id}/workspaces/{workspace_id}
```

Darnell fills `{destination_id}` with the destination's ID and `{workspace_id}` with the ID of the project's workspace. The HTTP method matters here, because the same path sent with `POST` is the Add a Telemetry Destination Workspace endpoint, which adds a workspace to the list. `DELETE` is the method for removal, and each request names one workspace.